# The Life of an Opportunity in the grant-rfp-writer Pipeline

In Anthropic's Small Business plugin, the grant-rfp-writer skill keeps a pipeline record: a single place listing every opportunity ever touched, each with one of seven states.

**Before posting: Watching.** The opportunity has been forecast or is anticipated but is not yet posted.

**After posting: Reviewing.** The go/no-go decision, meaning whether to bid at all, is in progress.

**Declined: No-bid.** The record keeps the reason. The skill's daily filter illustrates the sort of reasoning involved in turning things down: an otherwise good fit due in four days with a portal registration requirement is a no, and a recompete whose incumbent is happy is usually a no.

**Accepted: Pursuing.** A go decision has been made and drafting is under way.

**Sent: Submitted.** The submission date and confirmation are recorded.

**Outcome: Won or Lost.** A win means post-award obligations now apply. A loss is logged with the debrief, if one was taken.

Two entries get particular emphasis. The skill calls the no-bid reasons the most valuable column in the table. Its argument is that nearly every solicitation recurs annually, so having the reasoning written down turns next year's decision into ninety seconds of work instead of an evening.

The second is the debrief after a federal loss. The skill advises taking it for three reasons: it is usually available on request, most small businesses skip it, and it is the only place where the actual scoring becomes visible.